The Zero-to-One Initiatives team is the rapid prototyping arm of Adalat AI, an Indian legal-tech nonprofit. Each initiative is staffed with a single engineer working with Claude Code, and the team runs 3 to 4 initiatives in parallel, each delivering a fully functional product within 30 days. CTO Arghya Bhattacharya said these are "Not mockups or wireframes" but working products put in front of court users, which lets the team skip the step of showing designs.